Creating a session and starting an outcome (a rubric-graded end result) can be one call instead of two in Claude Managed Agents, which is in beta. Include exactly one `user.define_outcome` event in the create request itself, and the agent starts working toward it. C# and Go spell the receiving field `InitialEvents`, Java and PHP spell it `initialEvents`, and its base name is `initial_events`.